**How do I dump the neighborhood of one node in a networkx graph into text for a Claude prompt?**

Use a hop-by-hop expansion, as the Python helper in the Claude Cookbook knowledge graph guide does. `G` is the directed graph built earlier in the notebook:

```python
def serialize_subgraph(center: str, hops: int = 2) -> str:
    nodes = {center}
    frontier = {center}
    for _ in range(hops):
        nxt = set()
        for n in frontier:
            nxt |= set(G.successors(n)) | set(G.predecessors(n))
        frontier = nxt - nodes
        nodes |= frontier
    sub = G.subgraph(nodes)
    lines = [f"({s}) --[{d['predicate']}]--> ({t})" for s, t, d in sub.edges(data=True)]
    return "\n".join(sorted(set(lines)))
```

Each hop follows edges in both directions from the frontier, meaning the nodes added most recently. The function then writes every edge among the collected nodes as `(source) --[predicate]--> (target)`, removes duplicates, sorts the lines and joins them with newlines. The default is two hops.